Pilots at a gliding club use a Java briefing app that already wraps its forecast provider in one object. The developer wonders whether that object has to become a global static before Claude's requests can reach it, and how a plain string gets back to Claude.

No global is needed with the Java SDK's beta tool runner. The function inside a `BetaRunnableTool` is a lambda, so it can call objects the application already holds. It must return a `BetaToolResultBlockParam.Content`, and text is wrapped with `BetaToolResultBlockParam.Content.ofString()`.

```java
WeatherService weatherService = new WeatherService();

BetaRunnableTool getWeather = BetaRunnableTool.of(
    GetWeather.class,
    input -> BetaToolResultBlockParam.Content.ofString(
        weatherService.currentWeather(input.location, input.unit)));
```

`GetWeather` is the input class with public `location` and `unit` fields. `WeatherService` stands for the app's own class, which could equally be a database client or an API wrapper, and its `currentWeather` method returns a `String`.